**The Claude Approvals switch in the Claude Ship Edit dialog**

The **Claude Approvals** control in an **Edit** dialog turns off the pull request approval check for a GitHub organization, or for a repository whose **Edit** dialog shows **Claude Approvals**. Go to **Organization settings > Claude Ship** (claude.ai/admin-settings/claude-ship), click **Edit** on the row for that organization or repository, and turn off **Claude Approvals**. You need an Owner role or the Claude Ship Admin permission. Stop requiring the check in GitHub beforehand.